A computer science professor named Tomás opens his lab's Claude Team workspace, hoping to switch it straight to the research discount he heard about at a faculty meeting. He clicks around the billing screens looking for a coupon field and finds nothing that seems to start the process.

The starting point is outside billing. To bring Claude Team plan for scientists pricing to a Team plan that already exists, the first step is completing the application flow at https://claude.ai/labs-verification/attestation. This flow verifies that he is eligible for the discounted plan, which is meant for principal investigators or equivalent at accredited universities and nonprofit research institutes. Only after he is verified can he apply the discounted pricing to the existing Team plan he manages, which he does in Settings > Account under Program verifications.